Claude for M365 measures Excel file risk in total used cells across all sheets, and you can estimate that total yourself. On each sheet, press Ctrl+End to move to the last cell, then multiply the last row number by the last column number. Add the results for all sheets. A last cell of Z100000 is column 26 and row 100,000, or about 2.6 million cells. Formatting on empty cells moves the last cell, so a sheet can count as larger than its data.